**Timeline: the launch of Claude for Financial Advisors**

**September 14, 2026.** Anthropic originally published its article announcing Claude for Financial Advisors, a suite of connectors and workflow skills for the research, prep and documentation tasks that occupy advisors' time. Connectors give Claude access to custodians, asset managers and wealth technology providers, while skills apply that information to specific tasks such as portfolio analysis and compliance checks. The advisor plugin, a single install that bundles skills and connectors, was available that same day. In the article, Anthropic recommended Enterprise plans for registered investment advisers and gave one reason: the audit logs that support recordkeeping are included in Enterprise.

**Friday, September 18, 2026.** The announcement invited readers to join a webinar on this date at 11AM ET.

**End of September 2026.** This was the cutoff for an introductory offer. Firms with no Enterprise license were told that they could request one through a form, after which an Anthropic team member would reach out with next steps. Those that requested a new license before the end of the month would also receive a one-time usage credit, meant to help them get started with the plugin.

**After original publication.** Anthropic updated the article to include additional connectors from its partners, so the updated list of connectors goes beyond the one first published on September 14, 2026.